**Which organizations see Microsoft 365 write tools switch on in Claude**

An eligible Team or Enterprise organization that first added Claude's Microsoft 365 connector before November 9 falls under a rollout that begins December 9. Two conditions decide which write tools are affected: the tool is off by default, and no admin has blocked it. Tools meeting both will turn on gradually rather than all at once, set to "Always ask." Anthropic announced this in the Claude changelog entry on Microsoft 365 connector write tools turning on by default.